Forty-five accepted Edit proposals against five rejected ones works out to 90 percent acceptance, but the Claude Code Analytics API returns the two counts and leaves that division to you. The same pair of numbers exists for MultiEdit, Write and NotebookEdit proposals. This Admin API labels them `accepted` and `rejected` and nests them under `edit_tool`, `multi_edit_tool`, `write_tool` and `notebook_edit_tool`, all within each record's `tool_actions` object.